**Q: What needs to be true before I put `speed: "fast"` on an agent in self-hosted Claude Managed Agents?**

Two separate conditions must hold, and they fail at different moments.

1. **Your server accepts fast mode for the model.** If it doesn't, you find out immediately, since saving the agent fails with `fast speed not supported for model`.
2. **Your inference provider serves the model in fast mode.** If it doesn't, the save goes through, but the agent's turns can fail.

A successful save therefore says nothing about the second condition. An agent requests fast mode by setting `speed` to `"fast"` (the field is `Speed` in C# and Go). Unless both conditions are met, leave the field out.